**Q: If a colleague reads our agent definition in Claude Managed Agents, will they find the MCP server's secrets in it?**

They won't, when the agent is set up the way Managed Agents handles MCP. The product splits the job in two. The Model Context Protocol (MCP) servers are declared on the agent. Credentials arrive separately: each session supplies them by referencing a vault, so secrets stay out of the agent definition.

The Messages API works differently. There, each request passes `mcp_servers` with a matching `mcp_toolset`, and for OAuth servers your code gets and refreshes the token and sends it as `authorization_token`. MCP support in Managed Agents is in beta for all models on the Claude API, Claude Platform on AWS, and Claude Models on Google Cloud (Anthropic managed).